**Fixing the Pay Period and Roster in the payroll-prep Skill**

Anthropic's Small Business plugin, kept in the GitHub repository anthropics/knowledge-work-plugins, includes a skill called payroll-prep. Its timesheet intake reference tells Claude to settle the shape of a payroll run before any data is pulled. Four items must be confirmed: the start and end of the period, counted as inclusive dates; the pay date, meaning the day money actually lands; the pay frequency, which is weekly, biweekly, semimonthly or monthly; and who is in the run, whether hourly crew, salaried staff or both.

Frequency gets special attention because, according to the skill, two options are confused constantly. Biweekly pay comes every two weeks and produces 26 runs a year. Semimonthly pay falls on the 15th and the last day of the month and produces 24. When an owner says "twice a month" but the previous period ran from the 1st through the 14th, Claude is instructed to ask rather than assume.

Month end is where period boundaries matter most. A week that straddles the 31st has hours in two months for job costing, yet it yields one paycheck. The skill keeps the pay period whole and leaves the split to the books sync.

Claude is also told to compare the active employee list with the last run. A hire who joined mid-period needs a confirmed start date, with any hours before it excluded. A termination needs the final date, any payout of unused paid time off (PTO) that is owed, and a check on whether state rules set different timing for the final check. For a person on leave, the questions are whether the leave is paid or unpaid and whether PTO is being drawn.